**Which CLAUDE.md the Claude Agent SDK reads**

The location of a CLAUDE.md instruction file determines what has to be enabled for the Claude Agent SDK to read it. A file at `~/.claude/CLAUDE.md` loads through `'user'`. One kept in the working directory, as `CLAUDE.md` or `.claude/CLAUDE.md`, loads through `'project'`. Choosing the `claude_code` preset does not decide the matter; these two values are setting sources, and they do. A Python agent names the project source like this:

```python
setting_sources=["project"]
```